Sheet music is dense, so a music publisher's agent on `claude-opus-5-6` often asks for a close-up of a few bars in the notation program. The developer added state that remembers the last close-up and interprets the following click relative to it. Since then, notes get edited in the wrong measure.

That state should be removed. In the beta computer toolset of the Anthropic Python and TypeScript SDKs, the `zoom` tool returns an image of a `region`, but it leaves the coordinate system alone. The points Claude sends afterwards remain pixel positions in the full screenshot, never in the zoomed image. The driver, the `BetaAbstractComputerToolset20260801` subclass, should treat a click after a zoom like any other click: if screenshots and display differ in size, apply the usual screenshot-to-display conversion, with no offset for the zoomed area.